Developers running an application on Claude Mythos 5.1 who want the latest Mythos release have a newer model to move to. Anthropic documents the upgrade, covering the changes involved in leaving the 5.1 version, as part of the Claude Fable 5.2 migration guide. The destination of that migration, and the model that currently leads the Mythos line, is Claude Mythos 5.2.